**Q: The Firetiger plugin for Claude Code is basically a single query command, right?**

No. Querying is one of six slash commands that the Firetiger plugin provides. Together they cover the observability lifecycle, starting with setup and instrumentation and continuing through active monitoring and incident investigation:

```
/firetiger:setup
/firetiger:instrument
/firetiger:create-agent
/firetiger:monitor-deploy
/firetiger:query
/firetiger:investigate
```

The first two get a project onboarded and add OpenTelemetry instrumentation to its code. `/firetiger:create-agent` creates monitoring agents, while `/firetiger:monitor-deploy` tracks deployments. You use `/firetiger:query` to query traces, logs and metrics with SQL, and `/firetiger:investigate` to begin a structured diagnosis session.